**Controlling Claude Tag while a Slack guest is present**

To keep Claude from answering while a Slack guest is in a channel, an organization stores `{"type": "restrict"}`. To let Claude answer, it stores `{"type": "allow"}`. A third option, `{"type": "channel_only"}`, has Claude answer using just the Bundles attached to that channel itself. Sending null removes whichever value is stored. All three are values of Claude Tag's `guest_policy` setting, which the beta Set Up Slack Channel endpoint of the Claude API accepts.

```json
{
  "slack": {"channel_id": "C0456EFGH", "workspace_id": "T0123ABCD"},
  "settings": {"guest_policy": {"type": "restrict"}}
}
```